Elena's error handler has a branch for each failure she has seen from her agent, and it throws an exception on anything else. She wants a default branch that still does something sensible with an unfamiliar error code.

In Managed Agents on Amazon Bedrock (beta), a `session.error` event carries an `error` object in one of several variants. `BetaManagedAgentsUnknownErrorObject` is the fallback variant, used when an unknown or unexpected error occurred during session execution. Clients that don't recognize a new error code can match on `retry_status` and `message` alone.

Her default branch therefore needs only those two fields. In Python, with `event` parsed from a List Events response:

```python
if event["type"] == "session.error":
    error = event["error"]
    print(error["retry_status"], error["message"])
```